A user working anywhere other than the terminal will see no list of suggested follow-up prompts after a turn, and that absence is documented behavior. The suggestions are drawn in the terminal alone, while every other surface displays nothing. The limitation applies to next-steps, a function-hooks plugin held in the anthropics/claude-plugins-community repository on GitHub.